**Control checks in the journal-entry skill's review checklist**

The `journal-entry` skill in Anthropic's finance plugin includes review checklist items that go beyond arithmetic. Before finalizing, the entry is checked for consistency with prior period treatment and for an appropriately set reversal flag, with the note that "accruals should auto-reverse". The checklist further verifies that supporting documentation is referenced or attached, that the entry is within the user's approval authority, and that there are no unusual or out-of-pattern amounts needing investigation.